# Which identity feature solves which problem on self-hosted Claude Managed Agents

Several kinds of tokens and secrets pass through a self-hosted Claude Managed Agents server. Matching each need to the right feature avoids setting up the wrong one. The first three below are optional and exist only on a self-hosted server.

**You want access to the server to follow your identity provider.** Use single sign-on. The server accepts tokens issued by your OpenID Connect identity provider and assigns roles according to group. Clients that authenticate with the server API key are not locked out, because that key continues to work.

**A service behind an MCP server must know which agent is calling.** Use agent tokens. Along with an agent's MCP calls, the server sends a signed token with a short lifetime, which lets the receiving side verify the calling agent.

**Credential secrets should live in a system that you already run.** Use the secret manager feature. The secrets of new vault credentials are then stored in your own secret manager in place of the server's database.

**An agent holds an OAuth token that expires.** This need calls for a server setting rather than an extra feature. Refreshing the token works only if the token endpoint's host is allowed. When it isn't, the agent's access ends as soon as the current token expires.

As an example, a team whose agents file tickets through an OAuth-protected MCP server might use all four: single sign-on with roles by group, a secret manager for the vault credential, an allowed host for refresh, and agent tokens so that the ticketing side can tell its callers apart.